**Do I need two calls to read a URL and run a local command?**

*I believed Anthropic-run tools and my own functions couldn't share a request, so I chain two calls. Still necessary?*

It isn't. One `tools` list in a Claude API request accepts a server tool, which Anthropic runs, beside a user-defined client tool, which you run. In Python:

```python
tools = [
    {"type": "web_fetch_20250910", "name": "web_fetch", "max_uses": 5},
    {
        "name": "run_command",
        "description": "Run a shell command on this computer and return its output.",
        "input_schema": {
            "type": "object",
            "properties": {
                "command": {"type": "string", "description": "The command to run"}
            },
            "required": ["command"],
        },
    },
]
```

The server entry carries a versioned `type`; yours carries a description and an `input_schema`. If both get called together, the response stops with `tool_use` and the fetch waits for your `tool_result`.